# Design note: session handling on our Claude Code self-hosted runners

**Context.** Our team runs Claude Code cloud sessions in a self-hosted environment, a public beta for Team and Enterprise plans. This note records four settings for the runner, the process that executes those sessions on our hosts.

**Concurrency: `--capacity 1`.** The flag sets the most sessions one runner handles at once, and all of them belong to the same locked owner. We keep the default of `1`. No environment variable exists for it, so any change goes on the command line, and every runner in the environment should carry the same number.

**Exit after work: `--drain-grace-sec 0`.** Until a shutdown signal arrives or the retire time is reached, this setting (`SELF_HOSTED_RUNNER_DRAIN_GRACE_MS`) determines when a runner exits once its active sessions finish. At the default `0` it leaves without polling for more. A positive value would keep it re-polling the locked owner's queue for that many seconds, but that costs per-session container isolation, which we want to keep. Following a first signal deferred with `--defer-shutdown-max-min`, the value is moot: the runner exits once it holds no sessions.

**Repository settings: `--confine-repo-settings enforce`.** A repository's committed settings might try to reach outside the session's workspace for reads or writes, set environment variables, or override our sandbox or hooks posture (`sandbox.enabled: false`, `disableAllHooks`). Under the default `warn`, the violation is logged and the session starts anyway, and `off` skips the scan. We want the session refused.

**Git: `--configure-git`.** Off by default, it writes a global git identity at startup, enables Anthropic commit signing, installs commit hooks that append a `Co-authored-by:` trailer, and turns on git push negotiation, which needs Claude Code v2.1.257 or later.

```bash
claude self-hosted-runner \
  --environment-secret-file /etc/runner/secret \
  --confine-repo-settings enforce \
  --configure-git
```